**What does "best-of-N verification" mean for Claude? Is it picking the nicest of several answers?**

The purpose is detection. You run the same prompt through Claude multiple times and compare the outputs with one another. Where they are inconsistent, a hallucination could be the cause, meaning text that is factually wrong or at odds with the context you supplied. Suppose you ask three times for the launch year in a company history, and one run gives a different year than the other two. That detail is the one to investigate. A mismatch is a possible sign and not proof. Best-of-N is one of Anthropic's advanced techniques for reducing hallucinations, and since none of them removes the problem entirely, critical information should always be validated.